**Surely unbuffered tool input comes over some special event in Anthropic's Python SDK? I can't find one to listen for.**

There is no special event to find. Fine-grained tool streaming, turned on per tool with `eager_input_streaming`, delivers its fragments through the same Streaming messages events as standard tool use in the Claude API. When you iterate over the stream opened by `client.messages.stream(...)`, each fragment has `event.type == "input_json"`, and its text is in `event.partial_json`. With `stream` as that open stream, this loop collects the pieces:

```python
input_json = ""
for event in stream:
    if event.type == "input_json":
        input_json += event.partial_json
```

For a response with a single tool call, the joined fragments form that call's full input. Guard your parse of the string, because the server didn't validate it and it may be partial or invalid JSON.